# Worked example: a session goes quiet after a worker was killed

A team runs Claude Managed Agents in a self-hosted environment, using the Python SDK's `EnvironmentWorker`. Their sessions attach a memory store, which the worker downloads into a directory under `/mnt/memory`. An operator kills the worker process, starts it again, and a session stalls shortly after the new worker claims its work item.

**What the session shows.** Its status is `idle` and its stop reason is `requires_action`. No error event exists. This combination, soon after a claim, matches a worker that failed the work item because a store would not mount.

**What the log shows.** The operator finds `something already exists at the memory store's path`. The killed worker left its directory in place, and the log names it. Removing that directory clears the fault, at a cost: edits inside it that had not synced to the store are lost.

**What else the log could have said.** Two other mount errors produce the same quiet session:

- `cannot create the memory store's folder` with `the worker host must make this mount path writable` points to permissions. The worker's user can't make directories under `/mnt/memory`, and `mkdir -p /mnt/memory && chown <worker-user> /mnt/memory` repairs it.
- `the work item carried no sessions token` means the per-session `secret` never reached the worker.

**Recovery.** After deleting the leftover directory, the operator sends `user.interrupt`. The work is re-queued and the next claim retries the mount. For future shutdowns, the team stops containers with a signal that the entrypoint turns into cancellation, so the worker's final upload still runs.